`GET /v1/organizations/plugins` is the List Plugins endpoint of the Claude API. It returns the Plugins created under an organization, ordered newest first. The results come from two places: the plugin marketplaces that belong to the organization, and the personal plugin marketplaces of its members. The endpoint is part of the Plugins API, which only Claude Enterprise organizations can use. Claude Platform (Claude Console) organizations and organizations with HIPAA readiness enabled do not have it.